using-dazzer is a skill in the Dazzer plugin for Claude, described in the marketplace listing as "the entrance to a Dazzer memory." A Dazzer memory is one that a person and their team's AI tools read from and save to. The skill sets out the verbs that read, save, correct, confirm, forget and track the work. It also covers checking before answering and saving what settles together with its source.